**Q: So if I leave `range` out of my schema, clinical-note-extract falls back to built-in limits, and an out-of-bounds number is flagged but still kept. Have I got that right?**

A: That's right. The clinical-note-extract skill in Anthropic's anthropics/healthcare repository has a table of default numeric plausibility ranges that apply when the schema omits `range`. They are sanity bounds, not normal ranges: heart rate, for example, is bounded at 20 to 300 bpm. According to the skill, a value that falls outside these bounds is almost certainly a unit or transcription error. Such a value should be flagged, not dropped, so it remains in the record with the flag drawing attention to it.